Python and TypeScript SDK users get a computer toolset class for `computer_toolset_20260801`, the toolset version of Claude's computer use tool for screenshot, mouse and keyboard control of a desktop. The class is in beta. It is one of two suggested starting points, the other being a partner's integration. Developers who use neither can handle Claude's tool calls directly in their own application.